Anthropic's April 30, 2026 article on the startup Kepler lays out the verification problem in finance. Every figure in a regulatory filing, deal pitch or research report has to be verifiable against source documents. Traditional tools can pull data, but an analytics system can't interpret a freeform question or decompose it into steps. AI systems can do the interpretation. They handle it in the same step as the computation, however, so the numbers they produce are generated by the model, which can make mistakes.